The wait tool belongs to async tools on the Claude Messages API, a feature in which your application answers a slow custom tool call with a `status: "running"` result and sends the real output later. Claude calls `wait` when it has nothing else to do or say until that output arrives. Your application answers the call, so the waiting happens on your side. If the tool didn't exist, Claude's only choices would be to check on the work again and again or to end its turn with nothing to say.